**A sample skill that carries a monorepo's house rules**

House rules for a backend monorepo, meant to be applied to every change and review, are the subject of one example skill in anthropics/terraform-provider-anthropic on GitHub. The YAML frontmatter at the top of its `SKILL.md` file states that purpose in a single line:

```yaml
description: House rules for the backend monorepo — apply them to every change and review.
```

The other frontmatter field identifies the skill:

```yaml
name: backend-conventions
```

This skill, `backend-conventions`, is found under the directory `examples/managed-agents/coding-agent`, which holds one of the repository's Claude Managed Agents examples.